An editor on a research desk sends a draft back because it blends three valuation methods without saying why each counts as much as it does. The worked example in Task 3 of the initiating-coverage skill, in the anthropics/financial-services repository, shows what such an explanation looks like, using made-up figures.

Each weight comes with a short reason. Discounted cash flow (DCF) receives 50% because confidence in the projections is high. Trading comps, the valuation from listed peers' multiples, receive 40% because the peer set is robust. Precedent transactions, the valuation from past deals, receive 10% because M&A is unlikely in the near term.

All three fall within the workflow's typical ranges of 40-60%, 25-40% and 10-25%. The 50/40/10 split is an illustration for one imaginary company, and the example's recommendation block repeats it when stating the methodology.